**Getting a finished deck, spreadsheet, or document from Claude**

Suppose you have an analysis and need slides. Asking "Turn this analysis into a 10-slide PowerPoint deck I can present on Monday" gets you a file that opens in PowerPoint. The same kind of request can return a document or a spreadsheet whose formulas work. Claude shows the result next to the conversation, ready to download or revise on request. File creation is part of the unified Claude experience, which merges chat and Cowork for Pro, Max, and Ultra users and for Team and Enterprise organizations that have **Chat and Cowork unified** enabled.